**Q: How do I get the Agent Sandbox controller onto my cluster for Claude Managed Agents sandboxes? Does the Helm chart bring it along?**

The controller goes in separately, before the `cma-sandboxes` chart. On every Kubernetes cluster except GKE, which has the Agent Sandbox add-on, a cluster administrator runs this script once:

```sh
sh sandboxes/kubernetes/install-agent-sandbox.sh --context CONTEXT
```

Run it from a checkout of the anthropics/anthropic-cli repository at the tag of the sandboxes release that you are installing, `sandboxes-v<version>`. Replace `CONTEXT` with the `kubectl` context of the target cluster. On GKE, skip the script and enable the add-on.